**My Claude Tag domain listing request came back 403. Where in the response does it say why?**

Look in the response body at `error.details.error_code`. List Bundle Domains, a beta organization endpoint of the Claude API, puts its endpoint-specific error codes in that nested field. The status alone won't tell you which one you hit, because all four documented codes share HTTP 403; `api_key_scope_missing` is one of them. Those codes aren't the only possible failures. Like any method, List Bundle Domains can also return the Claude API's general HTTP errors, so your error handling should cover those in addition to checking `error.details.error_code`.